Text, tables, images, webpages and PDFs can all become context shared between a person and an AI when the person adds them as cards to a visual workspace. Answers arrive in the same form: a question prompts the AI to stream cards into the workspace, so the session is not confined to one chat thread. This card-based design is how Cove, a product built on Claude models, runs each session.